**My RPG Maker project has gotten big and I'm sure there are mistakes hiding in it. If I run the bug-finding command in RPG Maker Helper, I get instructions and make the fixes myself, right?**

That's right. The command is `/bug-hunt`, one of five in the RPG Maker Helper plugin by oasis-b, which is listed in the Claude marketplace. It finds bugs in the RPG Maker project and explains how to fix each one in the editor. Because the plugin is read only, the changes are yours to make in RPG Maker MV or MZ, following the explanation that Claude gives for each bug.